**I ran /add-dir on packages/app, which is already inside my project. What does that actually do in Claude Code?**

It loads that folder's skills, commands, and agents, and nothing more. Claude Code already has file access to every subdirectory of the working directory, so `/add-dir` has no access to grant in this case.

One safety check comes first. Claude Code works out the directory's real location, following any symlinks, and confirms that this location sits inside the working directory. The skills, commands, and agents are loaded only after that check. If the real location can't be resolved, Claude Code loads none of them and shows a message saying the directory "couldn't be resolved to a real location."